**Server-to-Server (S2S) OAuth in Zoom**

Server-to-Server OAuth, or S2S OAuth, is the flow that the `zoom-oauth` skill of the partner-built Zoom plugin (in Anthropic's knowledge-work-plugins repository) assigns to automating Zoom tasks on one's own account. According to the skill, it uses the `account_credentials` grant type and issues a token that lasts 1 hour with no refresh, so an app requests a new token instead. The skill's production pattern, `examples/s2s-oauth-redis.md`, caches the token in Redis.